**`/incident-response` skill**

`/incident-response` is a skill in the Engineering plugin for Claude Cowork. It runs an incident response workflow in three parts: triage, communication, and writing the postmortem. The skill comes already structured to walk through an incident channel and reconstruct a timeline, and it ships alongside other incident-and-ops skills as a starting point for a team.